`scope-errors-to-changed` is an input of the `validate-plugins` action in anthropics/claude-plugins-community, `false` by default. When it is `true`, a violation of a per-entry invariant (I3 to I6, I8 to I11) on an entry that the PR did not change is downgraded from ERROR to WARNING, so a preexisting defect on the base branch cannot block an unrelated PR. The whole-marketplace invariants I1, I2 and I7, which have no entry name, always error. Enabling `fail-on-warnings` defeats the downgrade.